A build engineer has scripts that handle failures from `mcp-inspector --cli`. The team is moving some multi-step checks to a persistent connection, and she assumes she must write a second error parser.

She can reuse the first one. When a command fails, `mcpdo`, the experimental connection client in the `@modelcontextprotocol/inspector` package, reports it as the one-shot MCP Inspector CLI does. It writes the same JSON error envelope, on a single line, to stderr. The exit codes match, and so do the `code` names inside the envelope. Her script captures stderr and the exit status:

```bash
mcpdo @my-server tools/list --format json 2> error.json
echo $?
```

Branches that switch on exit status or on `code` carry over from the one-shot CLI.